Working and paying off are different questions for cache refreshes. A separate Anthropic test confirmed that a `max_tokens: 0` request renews the prompt cache on Claude Haiku 5.5. Relative to input price, though, each such keep-alive request costs double what it does on Claude Sonnet 5.5 or Claude Opus 5.5 by list prices, because cache reads are 0.1x rather than 0.05x. For that reason, picking between the 5-minute and 1-hour durations on Haiku 5.5 goes by the any-model rules.